**Q: New to MCP here. If clients and servers differ so much in what they can do, how does the protocol avoid assuming everyone supports everything?**

Through capability negotiation. In the Model Context Protocol (MCP), participants declare what they support, and the protocol adapts to those declarations rather than assuming a feature is available.

Capability negotiation is the concrete form of the MCP design principle "interoperability over optimization." That principle exists because MCP runs across clients, servers and models whose sophistication varies widely. It prefers features that degrade gracefully to ones that work only when every participant is equally capable, and declaring support is what lets the protocol adjust to the participants actually involved.